Finding a bug in a pull request, proving it, deciding whether it matters, fixing it and attacking the fix can each go to a separate Claude agent. In that arrangement the bug hunter does the finding, the verifier supplies a failing test as proof (executed by the project's code), the skeptic rates how much a fix is worth, the patcher makes the change, and the reviewer attempts to break it. Anthropic's claude-quickstarts repository on GitHub has this design as the pull request review crew, under `pr-review-crew/`, and it applies to every pull request marked ready for review.